A tutoring platform has a runbook that restores the agent database and brings everything back up in one pass. This time, two grading agents were frozen after the backup was taken, and they have to remain frozen.

For self-hosted Claude Managed Agents, the team breaks the pass in the middle. They follow the procedure called "Restore a database backup" but stop before its "Start the old server" step. Then they start only the servers and leave sandboxes off. A restore undoes pauses made after the backup, so an administrator needs running servers to pause the grading agents again before any sandbox starts.

One check precedes starting the servers. If the team has rotated the encryption key since the backup was made, they give the server both keys first, and only then start it.